File names are missing from file activities in the Compliance API Activity Feed: as of September 24, 2026, the `filename` field is always `null`, an empty string, or omitted. Sensitivity information is a different matter. For a file that a member uploaded into a project or a chat, `GET /v1/compliance/activities` shows the labels from Microsoft Purview, which go by the name MIP labels.